**I've wired up the S3 side for EFS before. A sister team uses Google Cloud Storage. Does Anthropic get in the same way there?**

Not quite. Customer-owned storage under Enterprise Frontier Safeguards (EFS, in beta) grants access differently on each provider.

On Amazon S3, you create roles in your account, and those roles give Anthropic access to the bucket. On Google Cloud Storage, the team creates two things for access: custom roles, and grants to Anthropic's accounts. The grants are what give Anthropic access to the bucket. The rest will look familiar, because both providers have you create the bucket and the encryption key in your own cloud account.